Settings in Claude Desktop took on the layout used on claude.ai in v18.35363.2 (2026-12-04), for third-party deployments. Pages were regrouped and some were renamed; System, for example, became Desktop app. Plugin browsing moved too: instead of the Directory dialog, people opened Customize > Plugins > Discover.